**Returning to the session behind a GitHub pull request**

Creating a pull request with `gh pr create` started linking the Claude Code session to that pull request automatically in version 2.1.27, dated January 30, 2026. To resume a linked session later, a user identifies the GitHub pull request by number or URL. The flag that this release introduced for the purpose is `--from-pr`.